**How an in-chat widget keeps talking to its host**

A widget rendered inside a chat iframe has to take in fresh tool results and report what the user does, and it keeps doing both while the conversation remains active. MCP apps, which are MCP servers that also serve UI components, handle this with a two-way connection between the iframe script and the host that persists instead of closing after one exchange. According to the `build-mcp-app` skill in the `mcp-server-dev` plugin (repository anthropics/claude-plugins-official), the script opens that channel through the `App` class, which comes from the `@modelcontextprotocol/ext-apps` package.